**Imported cookies in the built-in browser: what follows an import**

Imported cookies let Claude use websites as the signed-in user in the built-in browser of Claude Desktop on third-party (3P), version 20.12914.0 or later. The organization's site policy, which sets the sites Claude can open, still applies, and so does Anthropic's site safety check. A sign-in to the organization's single sign-on can come along and open its other websites too. Sign-ins that would end when the other browser closes last 30 days here. Turning off `builtinBrowserDataImportEnabled` later leaves the cookies in place until they expire or the user clicks **Clear browsing data**.